**Trading speed and cost against reasoning depth in Claude Code**

Simple tasks finish faster and cost less at a low effort level; complex problems get deeper reasoning at a high one. For any model without a saved level, Claude Code takes its default from the `effortLevel` setting, which stays unset until someone adds it. Any settings file accepts the key, though the user file `~/.claude/settings.json` is disregarded for Opus 5.5, Sonnet 5.5, Haiku 5.5, Fable 5.2 and later models. The deepest level it accepts looks like this:

```json
{
  "effortLevel": "xhigh"
}
```